**Readable names for some files, bare IDs for others**

A newspaper's archive tool draws on two Compliance API outputs for claude.ai uploads: upload events and chat messages. Rows built from events never have a readable classification name. Rows built from messages have one only sometimes, and the developer suspects a parsing bug.

The pattern is normal for Microsoft Purview sensitivity labels, which are in beta for Claude Enterprise organizations. An entry in `purview_sensitivity_labels.labels` can include `label_name`, the name stored in the file. File metadata and chat messages can return it, and the Activity Feed doesn't. Files uploaded before December 9, 2026, have no `label_name`, and some newer files don't store one.

For chat files, take the name from Get file metadata or Get chat messages, with a fallback to the GUID that each entry has. In Python:

```python
text = label.get("label_name") or label["label_id"]
```